**The `close_tab` browser tool**

`close_tab` is a tool in the browser toolset of the Claude platform's beta Messages API. It closes the tab with the given `tab_id`. Its input type is `BetaBrowserCloseTabInput`, which has exactly one field:

```
BetaBrowserCloseTabInput
  tab_id: string
```

The `tab_id` string names the tab to close, and the API reference does not mark it as optional.